A museum registrar, Ines, wants a reusable way for Claude to handle loan paperwork. Her instinct is to write twenty sample requests first and try them all at once.

Anthropic's Complete Guide to Building Skills for Claude points her the other way. Anthropic reports that the most effective skill creators take one challenging task, iterate on it until Claude succeeds, and then extract the winning approach into a skill. According to the guide, this leverages Claude's in-context learning and gives faster signal than broad testing.

So Ines picks her hardest case, a multi-object loan with an unusual return schedule, and keeps refining her instructions until Claude gets it right. She turns that approach into the skill. Only then, with a working foundation in place, does she follow the guide's next step and expand to multiple test cases for coverage.